**When do I use `research-start` in the legal-clinic plugin, and how do I call it?**

Use it in any of three situations: you are a law clinic student asking where to start researching, you want a research roadmap for an issue, or you need gaps identified in research you already have. The skill ships in the legal-clinic plugin in Anthropic's anthropics/claude-for-legal repository, and it takes the legal issue as its argument. The skill's own example looks like this:

```
/legal-clinic:research-start "habitability defense to nonpayment eviction in [State]"
```

What comes back is a set of leads and frameworks for you to verify, not authoritative citations.